Callum, a 41-year-old landscape gardener, is on a job site when he learns that he must confirm his age to keep using Claude. His passport and driving license are at home, and he would like to get started without them.

Facial age estimation suits his situation if it is offered to him, since available options may vary. With this method, Callum takes a selfie, and the technology of the verification provider (Yoti or Persona) estimates his age from it. No ID document is needed to start. The selfie may not settle things alone, though: he may be asked for an ID if more information is needed. In that case he would have to fetch a document to finish Claude's age check.